Rosa teaches a night class in web development and spent a weekend running throwaway experiments with Claude Code at claude.ai/code. Each experiment was a cloud session, meaning a Claude Code session that runs on cloud infrastructure. Now a dozen of them clutter her view, and she wants them gone for good.

Deleting is the action that does this. A deleted cloud session disappears from claude.ai/code, and there is no way to undo it. Claude Code asks for confirmation before it deletes a session, which gives Rosa one last chance to check that she picked the right one.

For a session she might want again, archiving is the better fit: it takes the session out of the sidebar's list, and **Unarchive** puts it back later. Deletion offers no such way back.